Every time Mateo wants Claude to respect his museum's visual identity, he screenshots the type styles from Figma and copies paragraphs of the voice guide out of Notion. The copies go stale within a month.

When building a brand skill (a reusable command such as /on-brand) in Claude Cowork, Mateo can add a connector for each tool he wants Claude to use, so that Claude works directly with those systems. The Figma connector reads published variables, type styles and components straight from the library file. The Notion connector pulls the brand guidelines and the voice doc from the place where his team already maintains them. Mateo adds both, and he keeps control of the permissions and access that each connector has.